Last month Marek, the Primary Owner of a hospital software company's Claude Enterprise organization, activated HIPAA compliance under "Data and privacy" in the organization settings and accepted Anthropic's Business Associate Agreement (BAA). He ticked the project off as done. Now a developer asks whether coding on her laptop with Claude is included, and Marek isn't sure he finished every step.

He has one more step to take. In Anthropic's BAA coverage rules, "the HIPAA configuration" means the configuration that the Primary Owner applies to Claude Code (local mode) and Cowork (local mode). Applying it is separate from enabling HIPAA for the organization, so Marek's earlier action did not include it. Once he applies it, Claude Code in the terminal (via Claude Enterprise sign-in), Claude Code in the Code tab of Claude Desktop, and Cowork in Claude Desktop become eligible under the BAA.